`Can't add to .mcp.json: it lists servers at the top level` is a Claude Code error about the layout of the `.mcp.json` file, which holds MCP (Model Context Protocol) server entries. The message means that the servers sit directly at the root of the JSON. To fix it, move them under an `mcpServers` key so that the file matches the project-scope format.